`https://<resource>.services.ai.azure.com/anthropic` is the default address for model calls when a self-hosted Claude Managed Agents server uses the `foundry` provider. For that address, give the Foundry resource's name in `inference.foundry.resource` (`CMA_INFERENCE__FOUNDRY__RESOURCE`). If the resource is reached somewhere else, such as through a proxy, give a URL ending in `/anthropic` in `inference.foundry.base_url` (`CMA_INFERENCE__FOUNDRY__BASE_URL`) instead. The two settings are either-or and shouldn't be set together.